**Q: I'm new to Anthropic's Operations plugin. I assume its risk-assessment skill only kicks in if I literally type "risk assessment". Is that right?**

No, the triggers are broader than that. The description of the risk-assessment skill, part of the Operations plugin in the anthropics/knowledge-work-plugins repository, lists four trigger phrases: "what are the risks", "risk assessment", "risk register" and "what could go wrong". It also names a situation that doesn't depend on any set wording: the skill applies when the user is evaluating risks associated with a project, vendor, process, or decision. Asking what could go wrong with a new vendor, for example, matches both a listed phrase and the listed situation.